A platform engineer is sketching where a coding agent should run. If it works on a developer's own machine, it might sit close to that person's passwords and to company systems. He looks for how a very large firm has handled the question.

JPMorganChase runs Claude Code in controlled environments on the firm's own infrastructure, as Anthropic described in an article dated November 9, 2026. One of those environments is Devspace, JPMorganChase's containerized development platform, where development happens inside isolated containers. The stated intent is to prevent agents from getting direct access to employee credentials or internal systems. Anthropic presented this setup under the heading "Built for a regulated firm," along with staged access and the firm's own approval of new Claude models.